One agent in Claude Managed Agents (beta) can show two approval behaviors. Calls to tools in the agent toolset may pause for the developer's decision when the toolset uses the `auto` permission policy, while calls to a custom tool proceed unapproved. A developer who expected the custom tool to wait as well has to give that tool a policy separately. In the Anthropic C# SDK, this means setting `PermissionPolicy` on the `BetaManagedAgentsCustomToolParams` object that defines the tool.